The `What failed:` line gives the cause behind Claude Desktop's card "Claude's SSH sign-in helper isn't working on this computer". Select **View details** to read it. The helper is the program that shows the OpenSSH client's prompts in an SSH remote session. When the line says `it is missing`, reinstall Claude Desktop on macOS or Linux. On Windows, update the app rather than reinstalling it, since uninstalling or resetting the MSIX package can delete data kept there.